Why did survival rates drop at three salmon farms last spring? A developer at an aquaculture analytics firm gives Claude years of water readings, feed records and published studies, and wants it to weigh several explanations instead of settling on one. Anthropic's sample prompt for complex research with Claude's latest models fits:

```text
Search for this information in a structured way. As you gather data, develop several
competing hypotheses. Track your confidence levels in your progress notes to improve
calibration. Regularly self-critique your approach and plan. Update a hypothesis tree or
research notes file to persist information and provide transparency. Break down this
complex research task systematically.
```

Temperature, feed and parasites can each become a competing hypothesis with a recorded confidence level, and the notes file lets the analysts follow the reasoning. The structure helps Claude move through a large corpus methodically and critique its findings as it goes.